**I thought Claude's legal summarization only produced prose. I need fields like parties and dates for a search index. Do I need a different tool?**

Claude can do that job too. Besides writing summaries, it can automatically extract important metadata from legal documents and categorize it. Examples include the parties involved, dates, contract terms, and specific clauses.

Extracted metadata organizes the information, which makes a large document set easier to search, analyze, and manage. Creating a searchable database of legal information, as you plan to do, is one of the uses where the capability helps most. The other two standout uses are contract management and compliance checks.